Nikhil has just configured where his media company's Anthropic organization should send its telemetry. His usual check is to refresh the receiving dashboard for a while and hope something shows up. He would prefer a step in his setup script that tries the target on demand.

The Anthropic Python SDK has a method for this in its beta organization API: `client.beta.organization.telemetry_destinations.test(destination_id)`. It tests a telemetry destination by sending POST /v1/organizations/telemetry_destinations/{destination_id}/test. The only argument is the destination's ID, and the result is a `BetaTelemetryDestinationTestResponse` rather than the `BetaTelemetryDestination` that `create`, `retrieve` and `update` return.

```python
result = client.beta.organization.telemetry_destinations.test(destination_id)
print(result)
```

Nikhil adds these lines after his setup step, with `client` as his SDK client.